Tomasz maintains a script that collects per-project Claude chat activity for a university's operations office. While listing the headers that his HTTP client should send, he wonders whether a version header is mandatory and what value to give it.

His script calls Get Chat Project Usage, the Claude API's beta endpoint at `GET /v1/organizations/analytics/apps/chat/projects`. On this endpoint the `anthropic-version` header is an optional string. The example request includes it with the value `2026-10-21`:

```bash
curl https://api.anthropic.com/v1/organizations/analytics/apps/chat/projects \
    -H 'anthropic-version: 2026-10-21' \
    -H "Authorization: Bearer $ANTHROPIC_API_KEY"
```

Tomasz can match that example by sending `anthropic-version: 2026-10-21`. The header is separate from the `date` query parameter, which chooses the day of activity to report. The firm requirements lie elsewhere: a Claude Enterprise plan and an API key with the `read:analytics` scope.